**Why a token exchange should not run in the sandbox**

The placeholder that hides a vault secret from sandbox code in Claude Managed Agents (beta) does not extend to what services send back. If the code uses the stored secret to request a token from a third-party service, the response delivers that token to the sandbox with no redaction. To keep it out of direct reach, perform the fetch yourself, outside the sandbox, and save the resulting third-party token in the vault.